**Weak and Strong Prompts for Agentic Coding: A Comparison**

An agentic coding tool, such as Anthropic's Claude Code, works through multi-step programming tasks from a developer's instructions. Anthropic's article "How to scale agentic coding across your engineering organization" sets weaker ways of instructing such a tool beside stronger ones. The table collects four of these contrasts.

| Situation | Weaker approach | Stronger approach |
|---|---|---|
| Asking for better performance | "make it faster" | "Optimize the database query to reduce response time from 2 seconds to under 500ms" |
| Responding to output | "fix the validation" | "The error handling is too generic—add specific validation for email format and password length" |
| Defining success | Abstract requirements | "Follow this existing API pattern [paste code]" or "Use this coding style [share guide]" |
| Building a feature | Specifying everything at once | "Create a basic user login form," then "add input validation," then "implement password strength requirements" |

The first row illustrates Anthropic's advice to use specific technical language in place of vague terms. The second applies specificity to feedback, where Anthropic says that the detailed comment guides improvement better than the short one.

In the third row, the brackets mark where the developer supplies existing code or a style guide. Anthropic says that concrete examples of this kind provide clearer direction than a requirement stated in the abstract.

The last row concerns pacing and not only wording. Anthropic's recommendation is to start simple and refine iteratively, and it says that the three-step login sequence tends to work better than a single request that contains every requirement.